Picture a developer choosing between two Claude configurations who is handed a long list of every imperfection in the test suite. A serious item, such as a noise floor larger than the effect being sought, gets lost among points that have no bearing on the choice. A few findings tied to that choice serve the developer better. Keeping to that handful is what makes an eval audit report most useful.